**An old tutorial says to set `budget_tokens`. Still right?**

*I'm following a guide that caps Claude's thinking with `budget_tokens`. I might use Fable, Mythos or a recent Opus. Does the advice hold?*

It is out of date for those models. On Claude Fable and Mythos 5/5.1/5.2, Claude Opus 4.6+ and Claude Sonnet 4.6+, the Messages API mode to use is adaptive thinking:

```json
"thinking": {"type": "adaptive"}
```

The status of `budget_tokens` falls into two groups. It is removed on Fable and Mythos 5/5.1/5.2, Opus 4.7+ and Sonnet 5+, where sending it returns a 400. It is deprecated on Opus 4.6 and Sonnet 4.6, so use adaptive there too. The tutorial's approach fits only models older than Opus 4.6 and Sonnet 4.6.